Developers sometimes hesitate to add `cache_control` to a carefully tuned Claude prompt for fear that the replies will shift. Output token generation is unaffected by the setting, and the response matches what an uncached request would return. What does change is the processing time and the cost of input that repeats between calls, which are the things prompt caching is designed to reduce.